**List Users in the Claude API**

List Users is the Claude API endpoint at `GET /v1/organizations/users`. Its job is to list the members of an organization. Each member comes back as an `OrganizationUser` object inside the response's `data` array, carrying the person's ID, name, email address, organization role and the time at which they joined. Results arrive one page at a time, and optional query parameters can narrow them by email or by role.